**When the competitive-analysis skill applies**

The `competitive-analysis` skill in Anthropic's anthropics/financial-services repository states in its description which requests it is for. It should be used when a user asks for a competitive landscape, competitor analysis, peer comparison, market positioning assessment, strategic review or investment memo deck. The description adds three trigger phrases, "who are the competitors to X", "benchmark X against peers" and "build a market map", and it extends to any request to systematically evaluate competitive dynamics across an industry.